**Outlook already inserts my signature, so why does Claude still close drafts with a short line and my first name?**

That is the expected behavior. Claude for Outlook usually ends a draft with a sign-off even when Outlook adds your signature below it. Which sign-off appears depends on your style guide, the description of your writing that Claude creates from your sent mail if you let it:

- If the guide contains your sign-off, Claude usually uses that.
- With no guide, or a guide that says nothing on the point, Claude usually writes a short closing and your first name.
- If the guide says you don't sign off, Claude adds none.

To get a different ending, tell Claude how you want drafts to end.